A youth sports league wants end-of-season standings computed by its own tiebreak rules and delivered as a slide deck for the awards night. The developer is tempted to attach every instruction folder the league owns, just in case.

Combining Agent Skills in one Messages API request suits tasks that span document types or domains: custom logic with document generation, Excel analysis with a PowerPoint presentation, or a Word report with PDF export. This job needs two Skills. Unused ones impact performance, so the rest stay out.

```python
client = anthropic.Anthropic()

response = client.messages.create(
    model="claude-opus-5-6",
    max_tokens=4096,
    container={
        "skills": [
            {"type": "custom", "skill_id": "skill_01AbCdEfGhIjKlMnOpQrStUv", "version": "latest"},
            {"type": "anthropic", "skill_id": "pptx", "version": "latest"},
        ]
    },
    messages=[{"role": "user", "content": "Rank the teams and build the awards deck"}],
    tools=[{"type": "code_execution_20250825", "name": "code_execution"}],
)
```

The Python request includes the code execution tool, which both custom and Anthropic Skills require.